Ahead of an investment club meeting, Walter, a retired engineer, wants more than a summary of a biotech stock. He wants something to read, something to adjust and something to show.

Given the company's SEC filings, trial protocol and patent filings, Claude can produce four things: an integrated research memo, a downloadable financial model, an interactive scenario dashboard and a patent cliff timeline. In a worked example with Claude Opus 5.5, that timeline mapped patent expiration dates against cash runway and projected revenue ramp under each scenario. Walter uploads the documents together and spells out the deliverables in his prompt.

One limit applies to all of it. Claude is a research tool, not a financial advisor. Its projections reflect the documents and assumptions provided and may not match actual outcomes, so Walter should consult a qualified financial professional before making investment decisions.